Validation of tool inputs is a step that always comes before execution in Claude API tool use. Claude produces the arguments for a tool call, and the application that owns the tool checks them before running any code. Take a `get_weather` tool whose schema requires `location` and restricts `unit` to `celsius` or `fahrenheit`: the application confirms that a location is present and that any unit is one of those two values, and only then fetches the weather.